**Watching one person's cloud sessions for changes**

*Question:* I've got a little poller that looks for Compliance API remote sessions with new activity, and it works nicely! Now I'd love to narrow it to one user with `user_ids[]`. Can I tack that on?

*Answer:* Not while sorting by update time. On the Claude Compliance API's `GET /v1/compliance/apps/sessions/remote`, `order_by=updated_at` has two requirements: the request must include `updated_at.gte` or `updated_at.gt`, and the only other filter allowed is `organization_ids[]`. Adding `user_ids[]`, `project_ids[]` or any other filter, or omitting the lower bound, returns a 400 `invalid_request_error`:

```text
order_by=updated_at requires updated_at.gte or updated_at.gt, and allows no other filter except organization_ids[].
```

Keep the poll to the sort order, the lower bound and, optionally, `organization_ids[]`.